Six tools make up a grants integration for nonprofits in the Claude marketplace. Three have names in the `list_` form: `list_grants`, `list_projects` and `list_project_matches`. The remaining three use the `get_` form: `get_grant`, `get_match` and `get_current_account`. This set belongs to Instrumentl, whose marketplace tagline is "Find, evaluate, and manage your grants."